The `anthropic_access` event is the activity that Access Transparency writes to an organization's Compliance API Activity Feed when an Anthropic employee views covered content. It records human access only. Anthropic's automated safety systems and classifiers keep processing that content as part of normal operation, and their processing does not generate `anthropic_access` events. When a classifier runs on a request, an event of this type appears only if a human reviewer subsequently views the content.